Two engineers at a drone-mapping firm disagree about how to point their survey-summary agents' server at the company mail machine. One prefers its name, and the other prefers its numeric address followed by `:587`.

For a self-hosted Claude Managed Agents server, `mail.host` (`CMA_MAIL__HOST`) takes a hostname or an IP address, so both styles are allowed. The `:587` suffix isn't: the value never includes a port, which has its own setting, `mail.port`, with a default of `587`.

The SMTP server's certificate settles the argument. The connection uses STARTTLS, and the certificate has to match whatever `mail.host` contains. Theirs was issued for `smtp.example.com` only, so the name wins:

```yaml
mail:
  host: smtp.example.com
  from: cma-server@example.com
  recipients:
    - alerts@example.com
```

On Docker Compose, a hostname must be written in full. After a restart, the `cma-server check-mail` command reports whether the SMTP server accepted a test email.